"Do not include markdown formatting or code fences in your response." is the closing line of both prompts in Anthropic's Python content moderation examples for the Claude API, `moderate_message` and `assess_risk_level`. Earlier in each prompt, Claude is told to answer with ONLY a JSON object in a format that the prompt spells out. The examples then hand the reply text straight to `json.loads`.

```python
text_block = next(block for block in response.content if block.type == "text")
assessment = json.loads(text_block.text)
```